Whenever Claude shows up in a new Slack channel at her translation agency, operations lead Ingrid likes to ask whoever added it what they plan to use it for. The audit log often names no one, so she ends up polling the whole office.

In Claude Tag, the product that brings Claude into Slack, attribution depends on how Claude is added. The **Add to channel** and **Approve and post** buttons, which appear in direct messages with Claude, make Claude join with its own `channels:join` permission. Slack logs the Claude app, and the member's selection stays invisible.

Ingrid should ask members to use an invite instead of the buttons:

```
/invite @Claude
```

Slack records an invite as the inviting member's action. Joins from an admin's auto-join channel pattern also show no inviter, so she may want those patterns reviewed too.